Claude Managed Agents, Anthropic's suite of APIs for building and deploying agents at scale, has a dedicated place in the Claude Console. The Console gives Managed Agents its own section. The product lets developers define agents, configure sandbox environments and start sessions from their applications, while Anthropic's infrastructure hosts the agent loop.